A sports site turns box scores into match recaps with the Claude API. Its developer sorts models by price per token and crosses out everything above the middle of the list, reasoning that a higher rate means a higher bill.

The cheapest configuration is frequently a stronger Claude model at lower effort, where effort is the request setting that runs from low to high. A stronger model tends to spend fewer tokens on the same task, so it can win on cost as well as score. The saving is a measured direction, not a fixed magnitude, so no set percentage can be assumed.

The pattern also has limits: it was measured at list prices on ordinary-sized tasks, and it depends on the benchmark. The developer should put the stronger tiers back on the list, run them at low effort on the site's own recap eval, and compare measured cost.